**A 400 error after pinning a geography**

If Claude Managed Agents answers with a 400 after a geography pin is added to a `model` object, check whether the selected model can be pinned at all. Models lacking support for geographic inference pinning reject the setting with that status code. Either select a model that supports pinning or remove the field responsible, `inference_geo`.